The "Virtual Agent Campaign Web and Mobile Wrapper" flow, part of the partner-built Zoom plugin for Claude, ends with two steps. Step five is to apply URL governance consistently, covering `_self`, `_blank` and `window.open`. Step six is to release with shared monitoring for engagement start/end metrics. Both follow the earlier work of embedding the Zoom Virtual Agent campaign URL in Android/iOS WebView containers and injecting bridge handlers.